Antwork, a social-media plugin for Claude, has a free plan, uses OAuth sign-in and needs no API key, according to its Claude marketplace listing. The plugin includes an MCP connector, itself named Antwork, which links Claude to the Antwork service by connecting to api.antwork.io.